An application on Claude Platform on AWS that counts tokens before sending a message needs two separate IAM permissions. The count, `POST /v1/messages/count_tokens`, is authorized by `CountTokens`, and the message itself, `POST /v1/messages`, by `CreateInference`. If the same application also looks up models, retrieving one with `GET /v1/models/{id}` requires `GetModel`, and fetching the list with `GET /v1/models` requires `ListModels`.